**How to attach typed profiles to knowledge graph nodes with the Anthropic Python SDK**

The Claude Cookbook guide "Knowledge graph construction with Claude", published March 23, 2026, enriches a NetworkX graph by having Claude write a structured profile for its most important nodes. The procedure has three steps.

**1. Describe the profile as Pydantic models.** `EntityProfile` holds a prose summary, a list of key facts and a nested `TimeRange`. Both ends of the range are strings, so they can hold either a date or a placeholder word.

```python
from pydantic import BaseModel

class TimeRange(BaseModel):
    start: str  # YYYY or YYYY-MM, or "unknown"
    end: str  # YYYY or YYYY-MM, or "ongoing"

class EntityProfile(BaseModel):
    summary: str
    key_facts: list[str]
    time_range: TimeRange
```

**2. Request the profile through structured outputs.** Pass the model class as `output_format` to `client.messages.parse`, and read the typed object from `response.parsed_output`. The guide uses `claude-sonnet-5-5` for this call. In the code below, `prompt` is the summarization prompt, already filled in with the entity's name, type, excerpts and relations.

```python
import anthropic

client = anthropic.Anthropic()
SYNTHESIS_MODEL = "claude-sonnet-5-5"

response = client.messages.parse(
    model=SYNTHESIS_MODEL,
    max_tokens=4096,
    messages=[{"role": "user", "content": prompt}],
    output_format=EntityProfile,
)
profile = response.parsed_output
```

**3. Run it on the hubs and save the result.** The guide wraps step 2 in a function called `summarize_entity` and applies it only to hub nodes, taken as the three nodes of graph `G` with the highest degree (the most edges). Each profile is written onto its node under the `profile` attribute.

```python
hub_nodes = [n for n, _ in sorted(G.degree(), key=lambda x: -x[1])[:3]]
for node in hub_nodes:
    profile = summarize_entity(node)
    G.nodes[node]["profile"] = profile.model_dump()
```

Fields are reachable by attribute, for example `profile.summary` and `profile.time_range.start`.